To stop a string of permission errors during a hackathon, the builder of a trivia-quiz generator gave its server the highest role on offer. The app is now headed for launch, and she wants a role that matches what the server really does: send prompts, count tokens and upload files.

For Claude Models on Google Cloud (Anthropic managed), that role is `roles/claude.user` (Claude User), a predefined Google Cloud IAM role. It contains everything in the read-only `roles/claude.viewer`, plus every other permission on workspace resources. Examples include `messages.create`, `messages.countTokens` and `environments.processWork`, and `files.create` is in it too.

The permissions checked on the Anthropic organization, such as `externalKeys.*` and `usageAnalytics.list`, are what `roles/claude.admin` adds on top, and the quiz server uses none of them. She replaces the Admin grant with `roles/claude.user` on the Google Cloud project.